To say which API version a call to the Claude Compliance API should use, put an available version such as `2026-10-21` in a request header. Every request must do this, whichever `/v1/compliance/*` endpoint it targets. The header that carries the version is named `anthropic-version`, and in a cURL command the option looks like this:

```bash
-H "anthropic-version: 2026-10-21"
```